The install scope check is a step in the cold-start-interview skill of the privacy-legal plugin (anthropics/claude-for-legal). If the working directory is inside a project rather than the user's home directory, Claude warns once that the plugin may be project-scoped and able to read only files in that directory. Claude then asks the user to confirm a choice: continue with project scope and move files into the folder, or pause and reinstall user-scoped as QUICKSTART.md describes. When the working directory is the home directory, the check is skipped silently.